"Who we are" is the opening section of the practice profile template in Anthropic's privacy-legal plugin (claude-for-legal repository). It records the company type, such as B2B SaaS, consumer app or platform, and whether the company is primarily a controller, a processor or both. It also notes where data lives, the size of the privacy team, the data protection officer (DPO) or "no formal DPO", the escalation contact, and any open regulatory matters. The regulatory footprint, for example GDPR, CCPA or HIPAA, lists only the regimes that apply.